**HR wants course completions flowing into our internal skills tracker. Does Anthropic expose that?**

*It's a homegrown tool, not a commercial LMS. We're on Claude Enterprise.*

A homegrown tool can read the data the same way a learning management system would. The Admin API lists your organization's Claude Academy enrollments, where an enrollment is one member's record in one course on Anthropic's course site. From those records, your tracker can show who took which course and who completed it.

Confirm eligibility before you build anything. The enrollments endpoint is available only to Claude Enterprise organizations, and a Claude Enterprise organization with HIPAA readiness enabled can't use it. If that setting is off for you, your organization qualifies.